**Opening devtools on the Claude Office add-in under WebView2**

On a Windows machine where Office uses WebView2, the Chromium engine, devtools for the Claude Office add-in take one action: right-click in its task pane and pick **Inspect**. Unlike macOS, which needs three settings turned on first, this case has "no gates," in the words of the debug command in Anthropic's `claude-for-msft-365-install` plugin. Should the menu lack Inspect, you can attach from a separate app by locating the add-in's URL among its WebView2 targets and clicking it. That app, available from the Microsoft Store, is Microsoft Edge DevTools Preview.